Dmitri maintains a Python service with the same rules in two places: a Pydantic class that checks incoming requests and a JSON dictionary he pastes into his Claude tool definition. Whenever he edits one, he forgets the other.

With strict tool use in the Claude Messages API, which makes Claude's tool input match the schema, one class can do both jobs. In this outline, each `# ...` stands for code not shown.

```python
class StampRequest(BaseModel):
    model_config = {"extra": "forbid"}
    # ...
    pe_license_number: str | None = Field(pattern=r"^PE-\d{5}$")
    # ...
stamp_tool = {
    # ...
    "input_schema": StampRequest.model_json_schema(),
    "strict": True,
}
stamp_request = StampRequest.model_validate(call.input)
```

`model_config = {"extra": "forbid"}` produces `"additionalProperties": false`, the setting strict tool use requires. `model_json_schema()` generates the `input_schema` from the class, and `"strict": True` sits beside it at the top level of the tool. `model_validate()` then checks `call.input`, the input Claude wrote, against the same class.